The scheduler in a returns-handling chatbot service parks any blocked retailer in a waiting queue and plans to release it on the date the block lapses. One retailer has been stuck there for weeks with no date to wait for.

That retailer's Claude Platform user profile, the record the service created for this end customer, shows `enforcement_status` as `banned`, and its `enforcement_actions` list has an entry whose `type` is `ban`. A ban means Anthropic has stopped serving the end customer where the ban applies and doesn't plan to serve them there again. It carries no end date, and the retailer can't clear it.

The scheduler should therefore send `banned` profiles down a separate path, with no release timer and no message suggesting steps the retailer could take to lift it. On Claude Platform on AWS, the enforcement fields don't always report actions.